A developer who wants outdated model-specific text flagged, without having the whole prompt replaced, can get three things from one Claude Code command: a report of what in the prompts and request code targets another model, a diff of proposed edits, and a list of what was deliberately left untouched. Review happens on the patch. The command is `prompt-audit`, part of the Claude API skill that comes with Claude Code, and it is invoked like this:

```text
/claude-api prompt-audit
```